Someone who wants Claude Cowork equipped with skills and connectors suited to their role gets them by installing plugins. A different need, having the same task run on a cadence, is met by scheduling a recurring task. Each builds on ordinary Cowork sessions, in which Claude completes multi-step work from an everyday-language description, and each is relevant to users on the legacy setup that separates **Chat** from **Cowork** in the message box.